Three endpoints fall under the data handling status of Claude Managed Agents (beta): `/v1/agents`, `/v1/sessions` and `/v1/environments`. None of them is eligible for HIPAA, a status that applies to all Managed Agents sub-features. They are also not eligible for zero data retention (ZDR), unless the deployment is self-hosted Managed Agents under Legacy ZDR. Sessions are stateful resources whose transcripts remain until you delete them.